Developers who need to diagnose a failing Zoom Video SDK application on Windows can turn to a short guide that matches symptoms to likely causes and lists the SDK's error codes with their solutions. The guide is called "Common Issues", and it ships inside the `video-sdk` skill of the Zoom plugin. That plugin, kept under `partner-built/zoom-plugin` in the anthropics/knowledge-work-plugins GitHub repository, is made for Claude and helps with planning, building and debugging integrations with Zoom.